An engineer automating database migrations finds that a cheaper Claude model handles most steps but stumbles on a few difficult decisions. She sketches a setup in which it asks a stronger model for help at those moments.

Her sketch is the advisor pattern: a cheaper executor runs the loop and consults a frontier model on hard decisions. It is one of exactly two shapes in which two Claude models were measured to beat one. The other is the orchestrator, where a frontier model plans and delegates bulk work to cheaper workers.

The advisor pays under two conditions: the capability gap between the models is wide, and the executor actually consults. Both shapes are architecture changes and need validation to match, so she should measure pass rate and cost per task on her eval, record how often consults happen, and compare against single-model setups.